# Code review: a service account update payload

A pull request adds this JSON body for the Claude API's beta Update Service Account endpoint, which edits a service account (a named non-human identity in an organization). The author's stated goal is to rename the account, keep its description, and remove its role.

```json
{
  "name": "release-bot",
  "description": null,
  "organization_role": null
}
```

**On `name`.** Please drop this line. The endpoint treats only `description` and `organization_role` as mutable, and a service account's name cannot be changed.

**On `description: null`.** This does the opposite of what you intend. Sending `null` clears the description, and the field ends up stored as an empty string. Preserving the existing text means omitting the key. If you later want different text, pass a string within the maximum length of 2000, and it replaces the whole description.

**On `organization_role: null`.** This removes nothing. For the org-level role, `null` is equivalent to omitting the key, and the role stays as it was. The values that replace the role are `"admin"` and `"developer"`.

**On the pattern.** The payload assumes that `null` has one meaning across the body, but its meaning is per field: it wipes `description` and is a no-op for `organization_role`. A serializer that writes `null` for every unset field would therefore erase descriptions while leaving roles alone.

If the real aim is to move the account from admin to developer and touch nothing else, this body does it:

```json
{
  "organization_role": "developer"
}
```